**Confirming that a region uses the customer's bucket**

To confirm that an end customer's Cloud Storage bucket has been verified and is in use for a region such as `us` or `eu` with Claude on Google Cloud's Agent Platform, retrieve the user profile's Google-managed data controls from the Claude API (beta) and read that region's entry in `storage.status`. A bucket that passed verification and is applied by the region shows `type: "active"`. The entry comes with `effective_bucket`, `failed_checks` and `validated_at`, and its type name is `BetaGoogleManagedStorageRegionActive`.